Claude Tag, which brings Claude into a team's workspace channels and threads, does not depend entirely on being tagged. Tagging Claude in a thread is how most tasks begin, but once Claude is active in a channel it can also pitch in on its own when it sees a way to help. How proactive it is depends on a per-channel setting, which ranges from replying only when tagged to acting on its own.